An artifact is a way to share a competitor teardown scorecard from Claude Cowork through a single link for product leadership. The user asks Claude to publish it, for example:

```
Publish that teardown scorecard as an artifact. Keep a "what changed since last quarter" note at the top.
```

Competitors ship weekly, so a static teardown ages fast. The scorecard is refreshed by re-running the audit skill, such as a custom `/heuristic-audit` skill, or by scheduling it.